**Reference card: which clock answers which latency question on the Claude API**

"It feels slow" can describe several different waits. The unit for judging latency in a Claude API application is the completed task, and the wait that counts is the one users experience. Four measures tell you where that wait originates.

| Question | Measure |
|---|---|
| When did the response begin? | Time to first token (TTFT) |
| When did something usable arrive? | Time to first visible output |
| When was it all done? | Time to finish (TTLT to some people) |
| How quickly did tokens flow? | Output speed, in tokens per second (OTPS) |

**Time to first token.** The clock starts when the request is sent and stops when the response starts, and a thinking token counts as a start. A model-dependent floor makes up part of it. The remainder is the time needed to read the uncached part of the prompt.

**Time to first visible output.** This clock stops at the first text or at the start of a tool call.

**Time to finish.** For a single request, it runs until the response is complete. An agent calls for a wider view. Suppose a coding agent makes six calls and runs a test suite between two of them: the user waits through all six calls and the test run, so the full task is the span to time.

**Output speed.** This is a rate, not a duration. It covers only the stretch between the first token and the last, so the delay before the first token is no part of it. Thinking tokens are included in the count.